`artifact-state` is the JSON state block that the project-artifact skill (anthropics/claude-plugins-official) uses when refreshing a status page. For a PR-driven project, its `workstreams` array holds one entry per pull request, shaped like this:

```
{"repo", "number", "workstream", "draft", "ci", "unresolved", "state"}
```

The skill says to keep these exact keys so that successive renders diff cleanly. They give the next refresh enough to report merged PRs, new PRs, CI flips and review-thread movement without re-reading the old prose.